**Briefing: the 17 computer actions of the Claude Messages API, grouped by purpose**

`ComputerToolUseBlock`, a type in the Claude Messages API reference for `/v1/messages`, is a union with 17 members. Each member is the tool-use block for one computer action. Sorting the action names by what they deal with gives these groups:

- **Keyboard (3):** `key`, `hold_key`, `type`
- **Cursor (2):** `cursor_position`, `mouse_move`
- **Mouse buttons (8):** `left_mouse_down`, `left_mouse_up`, `left_click`, `left_click_drag`, `right_click`, `middle_click`, `double_click`, `triple_click`
- **Scrolling (1):** `scroll`
- **Pausing (1):** `wait`
- **Capturing the screen (2):** `screenshot`, `zoom`

**Time limits.** The `hold_key` and `wait` actions each take a `duration` in seconds, capped at 300. With `ComputerWaitInput`, the duration is how long to wait. With `ComputerHoldKeyInput`, it is how long to hold down the key or key combination named in `text`, which is written in the key syntax of the `key` action. This `hold_key` input leaves the key name as a placeholder and holds for two seconds:

```json
{"text": "<key or key combination>", "duration": 2}
```

**Seeing the screen.** The `screenshot` action takes a screenshot of the screen. Its call is a `ComputerScreenshotToolUseBlock`, and the input inside that block is a `ComputerScreenshotInput`.

**Configuration.** Config overrides have types of their own, separate from the inputs and the blocks. Overrides for `screenshot` are held by `ComputerScreenshotConfig`, and overrides for `scroll` are held by `ComputerScrollConfig`.